**Q: Since root has to own the status line script, I assume it runs as root and can take as long as it needs to query our billing system?**

Neither assumption holds. Claude Desktop on third-party (3P) starts the status line program as the user who runs Claude Desktop, not as the file's owner, so it works with that user's permissions. It starts with no arguments and no window. There is also a time limit of 10 seconds. When that limit passes, Claude Desktop stops the program and anything the program started, so a child process doesn't escape the limit. Any lookup that the program makes has to finish, and the line has to be printed, within those 10 seconds.